A lab technician has a vendor's measurement library written in native C++ and a dashboard written in C#. The project has nothing to do with video calls. He just needs the two to talk, including events raised on the native side.

The Zoom plugin's `video-sdk/windows` skill includes material for this case: an 8-pattern C++/CLI wrapper guide, in `examples/dotnet-winforms/README.md`, for wrapping any native C++ library for .NET. The skill singles out three of the patterns.

Pattern 1, the basic wrapper structure, covers project setup and class layout. Pattern 3 uses `gcroot` for native-to-managed callbacks, which suits his events. `gcroot<T^>` keeps the garbage collector from collecting managed references held in native code. Pattern 4 handles cleanup with a destructor plus a finalizer, written `~Class()` and `!Class()`, for `IDisposable`. The same file has a Common Errors part for troubleshooting the wrapper.